# Decision Guide: Reading Zoom MCP Error Messages

The zoom-mcp runbook, part of the partner-built Zoom plugin for Claude in Anthropic's knowledge-work-plugins repository, pairs Zoom MCP errors with a likely cause and a fix. Start from the code in the message.

**Is the code `-32001`?** Two different messages share it, so read the text.

- With `-32001 Access token is required`, the token environment variable is probably missing or empty. Export `ZOOM_MCP_ACCESS_TOKEN`, then restart Claude Code.
- With `-32001 Invalid access token, does not contain scopes:[...]`, the brackets name the missing scope, a permission on the OAuth token. For `meeting:read:search` or `meeting:read:assets`, add the scope and mint a new user token. For `cloud_recording:read:list_user_recordings` or `cloud_recording:read:content`, the listed fix is to add the scope.

**Is the code `-32602`?** The message `-32602 Can not found tool: ... in this MCP Server` likely means that the call went to the wrong endpoint surface or used the wrong tool name. Re-run `tools/list`, and use the current tool names for the MCP server that is active.

**Is the code `-32603`?** Two likely causes stand behind `-32603 Call handle error`: required parameters are missing, or call handling failed on the server side. Compare the required arguments with the live schema and retry.

**Does the message mention an upstream 400?** In `Upstream API returned error status code: 400 ... invalid param`, the likely trouble is a parameter value that was handed on to the underlying Zoom API and was invalid. Fix that one argument value. An example is `parent_id` for Docs creation on the dedicated Zoom Docs server.